**400 from `claude-opus-5-6` on a request body that Sonnet 5.5 accepts**

*Same JSON, new model ID, instant 400. The body includes `"thinking": {"type": "between_tools"}`. Did I misspell something?*

The spelling is correct, but the value doesn't carry over. `between_tools` is the thinking type that switches off up-front thinking on Claude Sonnet 5.5. Claude Opus 5.6 refuses it, and a Messages API request containing it comes back with a 400 error.

You have two fixes. One is to delete the `thinking` parameter. The other is to keep it and change the type:

```json
{
  "model": "claude-opus-5-6",
  "max_tokens": 16000,
  "thinking": { "type": "adaptive" },
  "messages": [{ "role": "user", "content": "..." }]
}
```

Adaptive thinking is on with either fix, since Claude Opus 5.6 thinks on every request.